# How Claude's consumer products use location

Anthropic's consumer products use location data in two ways, and only one of them is under the user's control. These rules cover plans such as Claude Free, Pro and Max, along with Claude Code when an account on one of those plans uses it. Commercial products such as Claude for Work and the Anthropic API are documented separately.

**Optional collection for product features.** Some features benefit from knowing roughly where the user is. Web search is one: a request for local results depends on a place. For such features, Claude may derive a location from the user's IP address. The user can disable this use.

**Mandatory collection for platform security and anti-abuse.** Anthropic also infers location for three purposes of its own: ensuring that usage of Claude complies with its terms, preventing abuse, and showing users the features available in their region. No toggle turns this off.

Both uses produce a coarse-grained location, meaning a broad area. They differ in how broad that area is and in what feeds the estimate.

| | Optional use | Mandatory use |
|---|---|---|
| Purpose | Enhancing product features like web search | Terms compliance, abuse prevention, showing regionally available features |
| Level | City/region | Country/region |
| Input | IP address | IP address and other signals |
| Can it be disabled? | Yes | No |

The use that a person can switch off is the finer of the two, at city/region level. The one that always applies works at country/region level.